**Keeping the sluggish first seconds out of the numbers**

Arjun's geocoding MCP server is slow for its first few seconds, so he has been running each benchmark twice and discarding the first result.

The MCP Inspector's load test replaces that habit with `--load-warmup <sec>`. It runs that long first, over the same connections, and leaves those calls out of every figure. `--load-duration` and `--load-requests` bound only the measured part, and the summary's `warmup` block reports what the warm-up ran.

```bash
mcp-inspector --cli <server> --method tools/call --tool-name search \
  --tool-arg query=mcp --load --load-warmup 5 --load-duration 30
```

This command warms up for 5 seconds and then measures for 30. If the warm-up stops early, the run ends there and nothing is measured. The flag is refused with `--load-steps` and `--load-ramp`, where the first stage already plays that part.